Can one model be exempted while the rest of a Claude Platform workspace runs with Zero Data Retention and customer-owned storage? It can't, and that holds even for a model with no data retention requirement. The way to handle some requests differently is to keep a second workspace and select the right one with an API key or a workspace ID. This all-or-nothing behavior per workspace is how the Enterprise Frontier Safeguards (EFS) beta operates.